**Filling in an access request for Claude usage and cost data**

A reporting job needs the right credential before its first call to the Usage and Cost Analytics API (beta). Work through the form below.

**Line 1: which numbers?** Write `GET /v1/organizations/analytics/usage` for token and request counts, `GET /v1/organizations/analytics/cost` for USD, or both.

**Line 2: where does the organization live?** The answer decides what to ask for.

- *Claude Console:* an Admin API key or an `org:admin` OAuth token.
- *Claude Enterprise:* a key with the `read:analytics` scope.
- *Claude Platform on AWS:* AWS credentials allowed the IAM actions `ListAccountUsage` and `ListAccountCost`. List every region that holds a workspace, because a request reports only on workspaces in its endpoint's region.
- *Claude Models on Google Cloud (Anthropic managed):* Google Cloud credentials with `usageAnalytics.list` for `/usage` and `costAnalytics.list` for `/cost`, used against the organization-level base URL.

**Line 3: does the job also call a legacy Admin API report?** Strike this line on AWS, where neither legacy report exists. On Google Cloud, only `GET /v1/organizations/usage_report/messages` can be requested. Console organizations have it and `GET /v1/organizations/cost_report`.

**Line 4: which client?** A job written with curl has to send this header on each analytics request:

```
anthropic-beta: analytics-usage-cost-2026-08-24
```

Jobs that use an SDK or the `ant` CLI can leave the line blank, as those clients send the header automatically.